The Console's "Get help" option opens the support messenger for questions about the Claude API or the Console. Log in to your Console account, click your initials or name in the lower left corner, and select "Get help" from the menu. The messenger appears in the lower right corner of the Console. From there you can search help resources, or click "Send us a message," click "Accept," and select your issue to chat with Fin, Anthropic's AI support bot. For Console Admins, Fin passes the inquiry to the Product Support team when it needs more investigation.